AWS GovCloud is excluded: Claude on Amazon Bedrock, `bedrock-runtime` included, cannot resume a stopped turn there. Outside GovCloud, both Bedrock offerings have the capability in beta, as do Microsoft Foundry, Claude Platform on AWS, the Claude API, and Claude Models on Google Cloud, whether Google or Anthropic manages it. The capability is Resumable Messages. Running through a cloud provider does not remove the need for the `resumption-2026-10-08` beta header, and the resumption token sent to continue the turn uses up part of the request size that the provider's platform allows.